**Questions and answers about the Domino Data Lab plugin for Claude**

**Does any part of the plugin run locally?**
Yes. The plugin includes a component called Domino Server, and the Claude marketplace listing marks it as running on your computer.

**How does the plugin help with calling outside language models?**
Its `domino-ai-gateway` component covers reaching external LLM (large language model) providers through Domino AI Gateway. According to the listing, the gateway is a secure proxy that provides centralized API key management, usage monitoring and compliance.

**Which providers does the gateway support?**
Supported providers include OpenAI, AWS Bedrock, Azure OpenAI and Anthropic.

**Is that the same proxy topic that web apps involve?**
A different component handles web apps. The `domino-apps` component is about deploying web applications to Domino Data Lab, with expertise in React apps (Vite) served behind Domino's reverse proxy. It covers port configuration, `app.sh` configuration, CI/CD and base path handling for SPAs (single-page applications).

**What covers data access from Python code?**
The `domino-data-sdk` component does. It covers the domino-data Python SDK, also identified as `dominodatalab-data`, which gives programmatic access to data in Domino.

**Which SDK client does what?**
`DataSourceClient` is for SQL queries and object storage, and `DatasetClient` is for dataset files. The component also covers TrainingSets.